An engineering analytics tool downloads transcripts of sessions that ran on developers' laptops. One enormous session returns a 429 even though the tool is nearly idle, and the on-call engineer is about to ask Anthropic for a higher request limit.

The response may be the Compliance API's "Server busy reading large transcripts" error, marked by `error.details.error_code` equal to `transcript_read_server_busy`. Only one endpoint returns it:

```text
GET /v1/compliance/apps/sessions/local/{session_id}/messages
```

It might occur for a page of a very large local session, meaning a session run on a user's machine. It can appear with either `order` value, so reversing the order doesn't rule it out.

This 429 is not a rate limit and not a limit on the organization. It doesn't mean that the shared limit of 600 requests per minute or any other request budget was exceeded. The tool should wait the seconds in `retry-after` and resend the same request.